**Asking Claude to work a problem out first**

Deciding whether a discount or a coupon should be applied first means comparing two orders of operations, which is the kind of task where reasoning before answering helps. To request that from Claude Opus 5.6 through the Messages API with the Python SDK, pass the `thinking` parameter with type `adaptive`:

```python
import anthropic

client = anthropic.Anthropic()

response = client.messages.create(
    model="claude-opus-5-6",
    max_tokens=16000,
    thinking={"type": "adaptive"},
    messages=[{
        "role": "user",
        "content": "Apply 25% off or a $15 coupon first on a $120 jacket?",
    }],
)
```